**Newbie formatting problem: my Claude API cost estimate logs as $0.00 for short prompts because I round to cents. How do people print this in TypeScript?**

Round to four decimal places with `toFixed(4)`, which keeps small amounts visible. After counting the planned request with `client.messages.countTokens`, convert the tokens to dollars and log the result:

```typescript
const countResponse = await client.messages.countTokens({
  model: "claude-opus-5-6",
  messages: messages,
  system: system,
});

const estimatedInputCost = countResponse.input_tokens * 0.000004; // $4/1M tokens
console.log(`Estimated input cost: $${estimatedInputCost.toFixed(4)}`);
```

The doubled `$$` is intentional: the first prints a dollar sign, and the second opens the template placeholder. A 500-token prompt logs `Estimated input cost: $0.0020`. The `0.000004` rate is the `claude-opus-5-6` input price, and the logged number estimates input only.